**Where does skill-creator keep the timing data for an eval run?**

The skill-creator skill, part of Anthropic's claude-plugins-official repository on GitHub, writes wall clock timing for a run to `timing.json`, located at `<run-dir>/timing.json`. The file has nine fields. Three cover the run overall: `total_tokens`, `duration_ms` and `total_duration_seconds`. The executor agent gets `executor_start`, `executor_end` and `executor_duration_seconds`, and the grader agent gets the matching `grader_start`, `grader_end` and `grader_duration_seconds`. The example in skill-creator's `schemas.md` looks like this:

```json
{
  "total_tokens": 84852,
  "duration_ms": 23332,
  "total_duration_seconds": 23.3,
  "executor_start": "2026-01-15T10:30:00Z",
  "executor_end": "2026-01-15T10:32:45Z",
  "executor_duration_seconds": 165.0,
  "grader_start": "2026-01-15T10:32:46Z",
  "grader_end": "2026-01-15T10:33:12Z",
  "grader_duration_seconds": 26.0
}
```